**Request headers for Claude custom connectors**

Request headers is a setting in the setup flow for a custom connector, which links Claude to a remote MCP server. It holds fixed credentials, such as API keys, that Claude sends on every request to the server. Use it when the MCP server authenticates with an API key, a bearer token, or another fixed credential instead of OAuth.